No chat history was lost when Anthropic changed the model selector for Free, Pro, and Max plans on October 29, 2026. A user who goes looking for an older chat will still find it in the account, including any chat held with the model that was removed that day from chat, Claude Cowork, and Claude Design: Claude Haiku 4.5.